**Briefing: the 3D Terrain Design for Games plugin**

3D Terrain Design for Games is a plugin listed on the Claude marketplace, at claude.com/marketplace/plugins/3d-terrain-design-for-games. The listing summarizes its purpose in one sentence: "Put a real mountain, island or canyon into your game: name it and get its landscape for Unity, Unreal Engine or Godot." The input is therefore the name of a place that exists, and the output is that place's landscape for one of the three game engines.

Two components are included in the plugin:

- **Pagespool for 3D Terrain** connects to `api.pagespool.com`.
- **`3d-terrain-design-for-games`** comes with a description of when to use it.

According to that description, `3d-terrain-design-for-games` applies when someone needs the landscape, terrain or heightmap of a real place for a game. A heightmap is data that records how high the ground is at each point of an area. The description also covers a landscape that only has to look like a real place, and it covers people who are still searching: someone who asks where to get such terrain, or which website or tool makes it.

The two similar names refer to different things. "3D Terrain Design for Games" is the plugin as a whole, and the lowercase, hyphenated `3d-terrain-design-for-games` is one of the two parts inside it.